Tomás, a platform engineer, has a check that calls a tool on an MCP server before Claude Code takes certain actions. When that call fails, he wants the action stopped. He has been wrapping the call in a shell script, because he knew how to make a command hook block on failure.

The wrapper is no longer needed for that. Claude Code 2.1.328 (November 19, 2026) added `"onFailure": "block"` for `mcp_tool` hooks, the hooks that call an MCP tool. The option already existed for command and HTTP hooks. With it set, a hook whose call fails blocks the action.

On 2.1.328 or later, Tomás defines the check as an `mcp_tool` hook and adds this field to it:

```json
"onFailure": "block"
```

All three hook types, command, HTTP and `mcp_tool`, then accept the same field.